# Meeting notes: evaluating self-hosted Claude Managed Agents

**Attending:** platform lead, two application developers, one analyst.

**1. Access.** Self-hosted Claude Managed Agents isn't open by default. The platform lead will request access from our Anthropic account team. One developer may already belong to a Claude Console organization that has access. If so, the step is to sign in at platform.claude.com and switch to that organization.

**2. Which console?** The analyst asked whether trial agents would be managed at platform.claude.com. They won't. The self-hosted server serves its own console, a webpage at the same address as the server's API, and it shows only what that server holds. It is separate from the Claude Console.

**3. Can non-programmers take part?** Yes. In the server's console a person can create agents, run sessions, and manage environments, credential vaults, memory stores, and skills, with no SDK or CLI to install. The developers prefer scripts and can do the same work from code or the `ant` CLI against the server's API.

**4. Do we need the identity team for a first look?** Not for a trial on one machine. The release ships with a mock sign-in provider, which takes the place of administrator-configured sign-in through an identity provider for that purpose.

**5. Sharing beyond one machine.** Someone suggested sending around a plain HTTP link. That fails, because without HTTPS the console's sign-in works only at `localhost` or `127.0.0.1`. A shared console needs a proxy that terminates TLS in front of port 8400, as part of the administrator's sign-in setup.

**Actions**

- Platform lead: contact the account team.
- Developer A: run the one-machine trial with the mock sign-in provider.
- Developer B: plan the TLS proxy.